Usage credits bought directly from Anthropic for a paid Claude plan (Pro, Max, or Ultra) are refunded in four situations, even though such purchases are otherwise generally non-refundable. The situations are upgrading to Team in place, moving a personal account to an organization (for example, with Bring what you can), closing the personal account with Start fresh, and the account closing at a domain claim deadline. Credits that have already been used are never refunded.